# Test plan: response handling for a Claude Opus 4.1 file-editing agent on Claude Fable 5.2

These cases exercise the code that reads Messages API responses, for an agent migrating from Claude Opus 4.1 or earlier to `claude-fable-5-2`.

**Block order.** Feed in a response whose first block has type `thinking`. The client must locate the reply by `type`. A client that reads `content[0].text` fails, because Claude Fable 5.2 can put thinking ahead of text.

**Thinking round trip.** Run a tool call and inspect the follow-up request. Each `thinking` block must appear unchanged with the tool results, even when it is empty.

**Thinking display.** Confirm that the `thinking` field is used as display text and nothing more. With `thinking.display` set to `"summarized"`, the interface should show readable summaries.

**Tool input parsing.** Arguments must go through a standard JSON parser. This step applies from Claude Opus 4.5 or earlier, as does replacing assistant prefills with system prompt instructions, so also assert that no request contains a prefill.

**Exact string matches.** Supply a string parameter that ends in a newline. Comparisons must tolerate it, for example in Python:

```python
matches = value.rstrip("\n") == expected
```

**Stop reasons.** Simulate `refusal` and `model_context_window_exceeded`. Each needs its own handling path.

**Tool definitions.** Check that the text editor, code execution and computer use tools are on their latest versions. The editor must be named `str_replace_based_edit_tool`, and a search of the codebase for `undo_edit` should find no remaining use.